`BetaOutputConfig` is the object that carries a task budget in the Claude API Java SDK. Its builder has a `.taskBudget(...)` call where the `BetaTokenTaskBudget` goes, and the config is attached to the request with `.outputConfig(...)`. Task budgets are a beta feature, so the request uses the beta `MessageCreateParams` and is sent through `client.beta().messages()`.

```java
.outputConfig(BetaOutputConfig.builder()
    .taskBudget(BetaTokenTaskBudget.builder()...))
```